To add an OpenTelemetry destination (an OTLP endpoint for API spans) on Claude Models on Google Cloud (Anthropic managed), authenticate with Google Cloud credentials, whether you work from the SDK, the `ant` CLI, or plain HTTP. In the CLI, don't sign in through `ant auth login`, and remove CLI credentials like `ANTHROPIC_API_KEY` and `--profile`. Over HTTP, for example with cURL, direct the calls at the organization-level base URL, the one that ends in `/claudeOrganization/invoke`.